Staff at a community radio station want one log line per completed chunk of their program-archive labeling, saying which job it was and how it turned out. Claude Managed Agents (beta) supplies both values on `workflow_run.status_ended`, the event that closes a dynamic workflow run (a job the agent starts for many-piece work). The handler drops the ID from the set of open runs and prints the ID with `event.result.type`. Python:

```python
case "workflow_run.status_ended":
    open_runs.discard(event.workflow_run_id)
    print(f"Run {event.workflow_run_id} ended: {event.result.type}")
```

TypeScript:

```typescript
case "workflow_run.status_ended":
  openRuns.delete(event.workflow_run_id);
  console.log(`Run ${event.workflow_run_id} ended: ${event.result.type}`);
  break;
```

Neither version exits the loop here. The TypeScript `break` leaves only the `switch`. Both keep reading, because the agent normally takes a turn on the run's ending notice and can start a further run.